**Where the orchestrator and its leaves are defined in claude-for-legal**

To find the orchestrator of a managed-agent cookbook in `anthropics/claude-for-legal`, open `agent.yaml`. The subagents, which the repository's contributor guidance calls the leaves, are YAML files matching `subagents/*.yaml`. Two more files complete the set, `steering-examples.json` and `README.md`. These four parts appear in every cookbook, and they sit together in a directory named for that cookbook, `managed-agent-cookbooks/<name>/`.